**A personal sign-in setting stops working after IT enrolls the laptop**

For months, Lucía, a data scientist, signed in to Claude Code through her lab's internal server using two lines in her own settings file. After IT enrolled her Mac and deployed a policy, Claude Code stopped honoring those lines.

She had set `forceLoginMethod` and `forceLoginGatewayUrl` in `~/.claude/settings.json` to name a Claude apps gateway, the self-hosted service between Claude Code and the model provider. That user-settings route, available in Claude Code v2.1.295 or later, is meant for machines with no managed settings. Claude Code ignores a gateway named in user settings once an administrator's settings reach the machine through any of these:

- a managed settings file
- a macOS plist or Windows HKLM policy
- a policy helper

Editing her own file again won't help. Lucía asks IT to put the two login keys in the managed settings they deploy.